**Opus is Anthropic's priciest tier, isn't it? I'm setting a worst-case budget off Claude Opus 4.6 rates.**

That would undershoot. In the current lineup the highest base price belongs to Claude Fable 5.2, at $8 per million input tokens and $40 per million output tokens. The legacy Claude Opus 4.6 sits below that at $5 / $25, and the current Claude Opus 5.6 is $4 / $20. Use the Claude Fable 5.2 figures if that model is among your options. It has something in common with Claude Opus 4.6: both default to `high` for the effort parameter on the Claude API. Its reliable knowledge cutoff is June 2026, compared with May 2025 for Claude Opus 4.6.